**Q: Our main Claude Tag bundle has a bunch of logins in it, and PR Steward needs just the package registry one. Can I enable only that credential?**

Not within that bundle. Turning on the **PR Steward** switch for a Claude Tag bundle covers every credential inside it, on every pull request that PR Steward works on in your organization. When a bundle holds more than PR Steward needs, create a new bundle containing only the needed credential, and turn on PR Steward for the new bundle instead. This matters because PR Steward works unattended and reads pull request text from other people, which could steer how it uses a credential.